`sync_status` is a field of the `plugin_marketplace` object in the Claude Enterprise Plugins API. It reports the outcome of the marketplace's most recent synchronization with its repository: `success`, `in_progress`, `failed_content`, `failed_transient`, `failed_auth`, or `failed_limits`. The field is `null` until a synchronization is first attempted. That attempt never occurs for a marketplace whose `source` is `manual`, so such a marketplace always shows `null`.